**Q: Ever since we added an upload rule to `access_policies`, the Claude Office add-in refuses my old `.xls` spreadsheet, though the rule names a label the file doesn't have. What's going on?**

The add-in fails closed when it can't read an attachment's sensitivity label. Once any `access_policies` statement targets `uploaded_file`, the resource type for attached files, an attachment with an unreadable label is refused rather than let through. That covers a package encrypted by Microsoft Purview and the legacy `.xls`, `.ppt` and `.doc` formats, so your spreadsheet falls under it. If you must upload files in those legacy formats, you need to convert them first.